# How to sort out the February 2025 tool versions for a desktop automation agent

An agent on the Claude API that ran shell commands, edited files and operated a desktop had three updated tool versions to consider after February 24, 2025. These steps follow what that release and the one three days later changed.

1. **Separate the shell and editor work from computer use.** `bash_20250124` and `text_editor_20250124` did what their previous versions did, but they were decoupled from the computer use system prompt. Neither required a beta header. A part of the agent that only ran commands and edited text could use them independently of computer use. A later text editor version, `text_editor_20250728`, was released on July 28, 2025.

2. **Adopt the updated computer use tool where desktop control was needed.** The `computer_20250124` version added six command options: `hold_key`, `left_mouse_down`, `left_mouse_up`, `scroll`, `triple_click` and `wait`.

3. **Send the beta header with that tool.** A beta header is a request header value that enables a beta feature. Of the three February tools, only `computer_20250124` required one, and its value was `computer-use-2025-01-24`.

4. **Block tool calls on the final reporting turn.** From February 27, 2025, the Messages API parameter `tool_choice` accepted a `none` option that prevents Claude from calling any tools. It fits a last request that asks for a written account of the session.

5. **Drop tool definitions that a request no longer needs.** The February 27 release also removed the requirement to provide `tools` when a request includes `tool_use` and `tool_result` blocks. A history of earlier tool activity could be sent without the definitions.